**400 errors in Claude for M365**

A 400 error, or the message "Something went wrong with your request", tells a user of the Claude for M365 Office add-ins that the LLM gateway or cloud provider rejected the request. This applies when the add-ins connect through a third-party platform: an organization's gateway, Amazon Bedrock, Google Cloud Vertex AI, or Microsoft Foundry. The provider's own message appears under `Raw error` after selecting Copy error details next to the error, and the gateway or provider logs contain further detail.